**`rbac_roles().permissions().list` in the Anthropic Rust SDK**

`client.organization().rbac_roles().permissions().list(PermissionListParams)` is the Anthropic Rust SDK method that lists the permissions of one RBAC (role-based access control) role. It sends `GET /v1/organizations/rbac_roles/{rbac_role_id}/permissions`, where `{rbac_role_id}` identifies the role in the organization. Once awaited, the call returns `Page<RbacRolePermission>`, a page whose items are `RbacRolePermission` values.

```rust
// params: PermissionListParams
client.organization().rbac_roles().permissions().list(params).await
```